Moving a Claude integration to Amazon Bedrock or Google Vertex AI calls for a check of how it supplies documents. If the code uploads files and then points to them with `file_id` in Messages API content blocks, that part will not carry over to either platform. The upload-once, reference-by-ID pattern depends on the Files API, which is unavailable on both Bedrock and Vertex AI.